# Troubleshooting: the FastMCP import fails in the MCP Python SDK

**Symptom.** A Python server for the Model Context Protocol (MCP) fails at this line:

```python
from mcp.server.fastmcp import FastMCP
```

**Cause.** The import belongs to version 1 of the MCP Python SDK. Version 2 renamed FastMCP, so the line fails there. Learners can hit this while following the Claude Academy course "Claude with Amazon Bedrock," whose lesson on defining MCP tools targets version 1, if they set up the project themselves and end up with version 2.

**Fix.** Keep the SDK below version 2. With uv:

```bash
uv add "mcp[cli]<2"
```

The equivalent pin with pip:

```bash
pip install "mcp[cli]<2"
```

**Confirm.** Once version 1 is installed, run the basic server setup, which takes only a few lines. It imports `FastMCP`, imports `Field` from pydantic for parameter descriptions, and creates a server named `DocumentMCP`:

```python
from mcp.server.fastmcp import FastMCP
from pydantic import Field

mcp = FastMCP("DocumentMCP", log_level="ERROR")
```

**A related mix-up.** When tool code copied from elsewhere looks different from the course's examples, look at its imports before changing versions. Two decorators with similar names exist. The MCP Python SDK's `@mcp.tool` derives a tool's JSON schema from the function signature. The Claude Agent SDK has its own `@tool` decorator for custom tools, which expects an explicit `input_schema` argument and not pydantic `Field` annotations on the signature. The imported SDK tells you which of the two styles the code follows.